**Allowing some Anthropic crawling but not all of it**

A website owner might want pages to appear in Claude's search results while keeping future material out of model training. That kind of selective choice is possible because Anthropic splits its web access among different robots according to purpose. Collecting public web data for model development belongs to ClaudeBot, fetching content that a user has directed Claude to retrieve belongs to Claude-User, and searching the web belongs to Claude-SearchBot. Site preferences can be set for each of the three individually.